**How to run and check a parent organization's project report in PHP**

This procedure uses the PHP SDK, a parent organization's key and the Usage and Cost Analytics API's beta reporting by project (header `analytics-usage-cost-2026-08-24`).

**Step 1: get past the access error.** Grouping or filtering by project returns `400` if an organization that the request reads has no access to project tags. Pass the other organizations in `organizationIDs`. The remaining rules for parent organizations apply as before.

**Step 2: request the total.** Send the same request, organization list included, without its group-by values.

**Step 3: compare.** Ignore a difference confined to the last few decimal places, as that is rounding. For anything bigger, work down this list:

1. Make sure the sum includes rows with no project or no tag value.
2. Read `dataRefreshedAt`, found beside `data`, on the report and on the total. A mismatch signals a refresh between them, so repeat both requests.
3. If the two agree, verify that the code read every page.
4. If it did, repeat both requests anyway. Results can change while a report is paged, and the timestamp can't reveal it, because all pages carry the first page's value.

**Names in other clients:**

| Client | Organization list | Timestamp |
| --- | --- | --- |
| API name | `organization_ids` | `data_refreshed_at` |
| curl | `organization_ids[]` | `data_refreshed_at` |
| PHP | `organizationIDs` | `dataRefreshedAt` |
| Java | `organizationIds` | `dataRefreshedAt` |
| C# | `OrganizationIds` | `DataRefreshedAt` |
| Go | `OrganizationIDs` | `DataRefreshedAt` |

In C# and Go, the field beside the timestamp is `Data`.